**get-started and remediate: comparing the two Griffin31 skills**

The Griffin31 plugin for Claude ships with two skills, get-started and remediate, alongside a Griffin31 connector whose address is api.griffin31.ai. A skill here is a set of instructions with a description saying when Claude should use it. The two descriptions in the Claude marketplace listing differ in trigger, place of work and pace.

| | get-started | remediate |
|---|---|---|
| Trigger | The engineer greets Griffin or Griffin31, or starts work on a tenant | The engineer asks to fix, apply or remediate one or more recommendation keys |
| What it does | Opens the Griffin31 account | Remediates Griffin31 recommendations |
| Where it acts | The Griffin31 account | The customer's Microsoft admin portals |
| Stated timing or pace | Used before replying; "gets to fixing fast" | "One approved change at a time" |

Two sample messages show the split. An engineer who opens a session with "hey Griffin" matches get-started, as would "hi" or "hello" addressed to Griffin or Griffin31. The description asks Claude to start with that skill ahead of any reply. No greeting is required, since beginning work on a tenant is listed as a trigger too.

An engineer who later asks to apply two recommendation keys matches remediate instead. That skill's description covers requests for several keys as well as for one, and it places the work in the Microsoft admin portals that belong to the customer. It also sets a condition on how the work proceeds: each change is an approved one, and the changes are made singly.